**Who decides whether a paused tool call gets approved?**

*I saw `approve(current)` in some Claude Managed Agents Go code and went looking for it in the SDK, with no luck. Also, my job sometimes runs overnight with nobody watching. What should happen then?*

That function is yours to write. When a tool call in a session (beta API) pauses with its permission evaluated to `ask`, your code makes the decision, either by asking a person or by applying a rule of your own. With nobody present, deny. A stub for an unattended run looks like this:

```go
func approve(e anthropic.BetaManagedAgentsStreamSessionEventsUnion) bool {
    // ask a person or apply your own rule; deny when unattended
    return false
}
```

In the event loop, begin from deny and move to allow only when approval comes back:

```go
result := anthropic.BetaManagedAgentsUserToolConfirmationEventParamsResultDeny
if approve(current) {
    result = anthropic.BetaManagedAgentsUserToolConfirmationEventParamsResultAllow
}
```

Then send `result` in the tool confirmation event.